**Kubernetes-projected service-account tokens on EKS: benefits and limits**

A Kubernetes-projected service-account token is an OIDC-compatible token that Kubernetes natively places in a pod. On EKS, the Anthropic SDK can read it from a file path and use it for Workload Identity Federation (WIF) with the Claude API, with no STS call. The mechanism is the same as WIF with Kubernetes. Compared with the STS path, it has two fewer AWS configuration steps. It works only inside a pod, and it also requires a cluster with an IAM OIDC provider enabled and `kubectl` access to that cluster.